Shop by Razorpay, according to Razorpay's own listing on the Claude marketplace, lets users shop across thousands of Indian D2C (direct-to-consumer) brands in one integration. The listing says this reach extends across stores built on Shopify, stores built on Fynd, and stores on other commerce platforms. The figure of thousands of brands is Razorpay's claim, and the listing names Shopify and Fynd as two of the platforms covered.